Nobody chose which model the agents used in two consecutive test runs of the Claude Code Migration Kit, Anthropic's starter kit for language migrations. During the C → Rust port recorded as Run 2 on 2026-06-11, every agent silently received the default, and in Run 3 the subagents all landed on the mid-tier model because the default went untriggered once more. To put that choice in front of a person, the kit's feasibility step now produces a Model plan, which a human decides on at a gate.